**DestVI: poor deconvolution**

DestVI is the scvi-tools model that deconvolves spatial data using a reference dataset. For poor deconvolution, the scvi-tools troubleshooting guide in Anthropic's Bio-Research plugin (anthropics/knowledge-work-plugins) gives three checks. The reference and spatial data should have more than 1000 genes in common. The reference should be tissue-matched and contain every cell type expected in the spatial data. Its quality can be inspected through the cell type counts.

```python
common_genes = adata_ref.var_names.intersection(adata_spatial.var_names)
print(f"Common genes: {len(common_genes)}")  # Should be >1000

print(adata_ref.obs['cell_type'].value_counts())
```